Before a Salesforce admin requests anything, the organization should check which Sales Cloud edition it can access. Without access to the latest Sales Cloud enterprise edition, it is not eligible for the beta of the plugin that brings Salesforce data and workflows into Claude. That plugin, Salesforce in Claude, is offered on all paid Claude plans to organizations that Salesforce approves through its beta sign-up.